**Q: I run content for a small team and want to know what we're not publishing. What gaps does the Marketing plugin's `/seo-audit` look for?**

The content gap analysis in the `/seo-audit` skill (Marketing plugin, anthropics/knowledge-work-plugins) identifies what's missing from your content strategy. It looks for topics and keywords competitors rank for that your site doesn't cover. It notes missing content types, meaning formats competitors use that you don't: guides, comparison pages, glossaries, tools and templates.

Funnel gaps are another target, defined as missing content at the awareness, consideration or decision stages of the buyer journey. The skill also looks for topic clusters, which are opportunities to build pillar pages with supporting content. The same step flags stale pages and thin content.